A gift processor at a community theater opens an envelope holding a check and a note signed only "the Williams family." Several supporters share that surname, and she wants to see them all before deciding whom to credit. Constituent search, part of the Blackbaud connector in Claude, handles this. A constituent is a donor record in Raiser's Edge NXT, and Claude can search them across the database by full or partial name. She asks:

"Find all constituents named Williams in our database."

Such a search helps locate donors when only part of a name is known, and it helps find family members. Once she has worked out which person sent the check, she should switch to that donor's full name, since full names give more accurate constituent lookups than partial ones.